**Compiler settings behind the TypeScript MCP weather server**

Code for the Model Context Protocol (MCP) weather server quickstart in TypeScript lives in `src` and compiles into `build`, which the settings `"rootDir": "./src"` and `"outDir": "./build"` establish. The compiler picks up `src/**/*` and skips `node_modules`. Language and module choices are `"target": "ES2022"`, `"module": "Node16"` and `"moduleResolution": "Node16"`, with `"types": ["node"]` alongside them. The options `strict`, `esModuleInterop`, `skipLibCheck` and `forceConsistentCasingInFileNames` are each `true`. All of these values belong in a `tsconfig.json` created at the root of the project.